**Commit history and CODEOWNERS in Claude Tag**

Claude Tag's clone of a GitHub repository includes the full commit history, so history questions are answered from the same checkout as code questions. Claude can report when a behavior last changed, which commit changed it, and who wrote that commit.

```text
@Claude in acme/data-pipeline, did the export retry behavior change recently? Find the commit that changed it, when it landed, and who wrote it.
```

If the repository keeps a `CODEOWNERS` file, questions about who owns a path draw on it too.